**Q: I'm new to this. What should the methods on my computer-use driver look like, and where do I find out what arguments the model passes?**

In the Anthropic Python SDK's beta computer toolset, each tool is a method on your `BetaAbstractComputerToolset20260801` subclass that takes `self`, a `context` and an `input`. The `input` is the parsed `BetaComputer<Tool>Input` from `anthropic.types.beta`, such as `BetaComputerScreenshotInput` or `BetaComputerTypeInput`. Read that type's docstring, because it is the tool's contract.

```py
from anthropic.tools.computer import BetaScreenshotResult, BetaToolsetCallContext
from anthropic.types.beta import BetaComputerScreenshotInput, BetaComputerTypeInput

# inside your subclass
def screenshot(self, context: BetaToolsetCallContext, input: BetaComputerScreenshotInput) -> BetaScreenshotResult:
    return BetaScreenshotResult(data=self.backend.png_base64())

def type(self, context: BetaToolsetCallContext, input: BetaComputerTypeInput) -> None:
    self.backend.type(input.text)
```

`self.backend` stands for your own connection to the desktop.